Revyl Atlas, according to Revyl's listing in the Claude marketplace, is "your team's shared record of how your software actually behaves." The listing says the record is built from what agents and people run on real devices, so both kinds of activity feed into it. The Revyl plugin lets a user browse Atlas from Claude.